Verdict statistics, both overall and by attorney, are available to Claude through the tools `Analytics-get_verdict_stats` and `Analytics-get_verdict_stats_by_attorney`. Analytics on judges and on law firms come from two related tools, `Analytics-get_judge_analytics` and `Analytics-get_lawfirm_analytics`. The shared `Analytics-` prefix marks all four as members of the Analytics group in Trellis, the plugin listed in the Claude marketplace as "Trellis - Claude for Trial Court Litigators".